**`BetaToolRunner.params` (Anthropic TypeScript SDK)**

`BetaToolRunner.params` is a read-only property that exposes the current conversation parameters of a tool runner. A `BetaToolRunner` is the beta helper that `anthropic.beta.messages.toolRunner()` returns. Through `params` you can read values such as the model in use and the message history, but the property is not a way to change them.

```ts
console.log('Current model:', runner.params.model);
console.log('Message count:', runner.params.messages.length);
```